**Worked example: a SOC 2 folder reviewed by Claude Cowork**

A team facing a SOC 2 audit wants its scattered policies, contracts, and records turned into a clearly named collection ready for review, so it gives Claude Cowork in the Claude desktop app access to the folder. The prompt makes three requests: retitle each file with its document type, effective date, and control area; group files by control category, such as Access Control, Change Management, and Incident Response; and flag control areas with documentation gaps. It sets the scope as security, availability, and confidentiality, and the period as January through December 2024.

Claude reviews the whole folder and produces a rename mapping, which matches files to their new names and is organized by control area. In this example its report covers 156 documents:

| Type | Count |
|---|---|
| Policies | 24 |
| Procedures | 31 |
| Contracts and agreements | 18 |
| Evidence and logs | 67 |
| Training records | 16 |

Access Control (28), Change Management (22), and Vendor Management (18) are well covered. Incident Response (8) and Data Backup & Recovery (6) may need attention. Claude finds no evidence of incident response testing or tabletop exercises, no restoration test evidence, and nothing for Business Continuity in the inventory. It then asks whether to proceed with the reorganization.

Next the team wants a control matrix, a table linking each control to its supporting documents:

```
Create a spreadsheet in this folder mapping each SOC 2 control to the
documents that support it. Include columns for control ID, description,
evidence documents, and coverage status.
```

Because Claude can write files directly to the folder, the matrix arrives as an Excel file to share with auditors, with nothing to copy out of the conversation.